Usage and cost figures are easier to act on when they are sorted into categories that the organization already tracks, whether that is a cost center or something else, such as a team. For Claude Enterprise, the sorting happens at the level of the claude.ai project: a label goes onto each project by way of the Admin API, and reports then add up usage and cost per label. This beta capability is called project tags.